**No Connect tokens section on the tunnel page**

An administrator opens an MCP tunnel's page in claude.ai, looks for **Connect tokens**, and finds no such section. That absence is one way to tell that the tunnel dates from the research preview. Two other signs point to the same conclusion: a **Beta** badge on the page, or a **Beta token**. Before following the Claude Enterprise steps for adding a server to a tunnel, the owner of a research preview tunnel should first review how to upgrade from research preview.